**I'm nervous about letting a self-hosted Managed Agents worker delete things from our memory store. Is there a dry run?**

There is: set `memory_sync_deletions="log_only"` on the Python `EnvironmentWorker`, the SDK worker that keeps your sandbox's memory directories in sync with the store. TypeScript spells it `memorySyncDeletions: "log_only"`, and Go uses `environments.MemorySyncDeletionsLogOnly`.

In this mode the worker applies exactly the checks that the default `"enabled"` mode applies. At the point where it would remove something from the memory store, it writes a log entry instead. Use those logs to audit the deletions before you trust `"enabled"`. This is a dry run for deletes only, since uploads and downloads keep going. If you want a worker that never deletes from the store, the option also accepts `"disabled"`.